Keeping an established assistant name

Customers of a travel booking site have known its trip assistant as Marlow for years. The engineering team has just rebuilt Marlow on Claude Managed Agents (beta), and marketing wants to credit the new technology without retiring a name that travelers recognize. Drafts so far include "Claude Marlow" and "Marlow Claude Edition".

Neither draft is among the forms that Anthropic's branding guidelines list as allowed. For partners who already have an agent name, the guidelines provide this pattern: "{YourAgentName} Powered by Claude". With the existing name filled in, the label becomes "Marlow Powered by Claude".

This form suits the situation because its condition is an existing agent name, which the site has. It also leaves the company's own identity in front, consistent with the rule that a partner's product should maintain its own branding. Claude branding is optional, so plain "Marlow" remains possible too.